Two things need handling when you rely on notifications about Claude Managed Agents (beta) sessions: the deliveries that arrive and the ones you miss. A missed one could leave an idle session unattended, so run a recurring job that lists sessions and inspects each idle one. For those that do arrive, check the signature every time. Together, the scheduled listing and per-delivery signature verification complete a webhook monitoring setup.